**From a cloud key to a protected workspace in three steps**

Getting a Claude Platform workspace under a key that you manage (a customer-managed encryption key, or CMEK) takes three Admin API steps: add the key, check it, and attach it. Treat the last step with care, since an attachment is permanent and data protected by a deleted key is beyond Anthropic's ability to recover. In the Python SDK, adding is `client.organization.external_keys.create(...)`, which returns an `ekey_<id>` ID. Checking and attaching then use that ID:

```python
client.organization.external_keys.validate("ekey_<id>")

client.organization.workspaces.update(
    "<workspace-id>", external_key_id="ekey_<id>"
)
```